**Looking up a Claude Tag workspace from inside Terraform**

*Short and practical:* Can Terraform translate my Slack workspace ID into the one Claude Tag wants?

*Answer:* Yes, through a data source that shares its type name with the workspace resource. Give it Slack's ID in `find_one_by`, and it finds Claude Tag's `slws_` workspace ID, which you pass as the resource's `id`:

```hcl
data "anthropic_beta_claude_tag_slack_workspace" "main" {
  find_one_by = {
    slack_workspace_id = "T01ABCD2EFG"
  }
}

resource "anthropic_beta_claude_tag_slack_workspace" "main" {
  id = data.anthropic_beta_claude_tag_slack_workspace.main.id

  settings = {
    enabled = true
  }
}
```

Before applying, add every stored setting you want to keep, because the first apply clears omitted ones permanently. For a newly connected workspace, check the Claude Tag spend limit before turning Claude on. The Claude Tag API is in beta for Claude Enterprise organizations.